Posts for a community radio station's social accounts are drafted by Claude in a Go service, and an editor must approve each one. When Claude requests three posts in a single turn, the approval prompts overlap and the service's shared record of decisions gets corrupted.

With the Claude API Go SDK's beta tool runner (`BetaToolRunner`, in the `toolrunner` package), denial happens through an approval gate inside the tool's handler, placed before the code that does the work. The outer loop can't do it, because the runner always runs the tools. Handlers for one turn run concurrently, so the gate must be safe to call in parallel. A lock from Go's standard library is one way:

```go
var mu sync.Mutex

func approved(post string) bool {
    mu.Lock()
    defer mu.Unlock()
    return askEditor(post) // the station's own prompt
}
```

The handler calls `approved` first and returns an error on a refusal, so nothing is published.